**What is Xvfb doing in a computer use setup?**

*I keep seeing the name while reading about Claude's desktop control and don't know what role it plays.*

Xvfb supplies the screen. The sandboxed environment for the Claude API's computer use tool includes a virtual display, which is a virtual X11 display server that uses Xvfb. That server renders the desktop interface, and the rendered desktop serves two purposes. It is what Claude receives as screenshots, and it is what Claude controls through mouse and keyboard actions. When your application handles a `screenshot` call from `computer_toolset_20260801`, the image shows this virtual display. When it handles `left_click` or `type`, the input goes to the desktop drawn there.